**`openTelemetry` in TypeScript, Java and PHP; `OpenTelemetry` in C#**

`openTelemetry` is the OpenTelemetry client option in the TypeScript, Java and PHP Anthropic SDKs, and `OpenTelemetry` is its C# counterpart. The related settings are named as follows:

| Purpose | TypeScript, Java, PHP | C# |
| --- | --- | --- |
| Include prompts and responses | `traces.contentMode` | `Traces.ContentMode` |
| Content limit per span | `traces.maxContentBytes` | `Traces.MaxContentBytes` |
| Link calls into a conversation | `conversationId` | `ConversationId` |
| Choose the tracer provider | `tracerProvider` | `AddSource("com.anthropic.sdk.csharp*")` |

C# has no `propagation` option.